While a long download continues across several calls, the results in between need no reminder of it, because every download event is reported exactly once. At the other extreme, a transfer quick enough to begin and end in the same call yields a lone `download_completed`, as one `browser_state` block allows a single entry per `download_id`. Both behaviors reflect how the Claude API's browser use tool (`browser_toolset_20260801`) defines `state_changes`: a record of events rather than an inventory of active downloads.